**Getting a person's address and full name from a Claude sign-in**

An app that wants the email address on someone's Claude account adds the `email` scope to its authorization request in the sign-in with Claude beta, alongside `openid`. The address then arrives in the ID token's `email` claim. The full name takes the `profile` scope and arrives in `name`. Requesting `profile` doesn't guarantee the claim, because an account without a name yields an ID token with no `name`.